Who can send a direct message to a Discord bot that is linked to Claude Code? The answer depends on installation, because Discord blocks DMs between accounts with no server in common. Placing the bot in a public community exposes it to DMs from all members there, whereas a single private server narrows the audience to that server's membership. This applies to the bot used with the Discord plugin (`external_plugins/discord` in Anthropic's claude-plugins-official repository), whose MCP server links the bot to Claude Code.